**How to check a K–2 science plan against the skill's rules**

A draft produced with `k12-lesson-plan-creation`, an agent skill in Anthropic's anthropics/k12-teacher-skills repository, can be checked against `references/science.md` ("Science — lesson pedagogy"), the file that the skill loads whenever the lesson's subject is science. For a kindergarten to grade 2 plan, work through these steps.

1. **Find the visual scaffold.** Every science lesson, at any grade, needs at least one, and it must come with a teacher-facing rationale that justifies the choice.
2. **Add up the minutes.** The overall timing and the timing of each part must be realistic, and the lesson must not be overloaded.
3. **Inspect the hook.** The phenomenon has to be directly observable. An abstract explanation, or a video of a distant phenomenon used as the primary hook, breaks a K–2 non-negotiable.
4. **Read the launch.** In the Launch Phenomenon phase the teacher shows or does the phenomenon, withholds the explanation, and asks "What do you notice? What do you wonder?" The plan should have the teacher record what students observe and ask, then post the driving question in simple language.
5. **Check the order.** Investigation before explanation is a second non-negotiable: students gather data first, and the teacher does not explain the phenomenon before they investigate.
6. **Look at how students record.** The Investigation is hands-on, with students observing, sorting, measuring or building. Their records are drawings with simple labels, so a fill-in-the-blank worksheet does not belong there.
7. **Examine the model task.** The third non-negotiable makes models the primary representation. A drawing that only illustrates the phenomenon falls short, because the drawing has to show mechanism.